A refusal on the Claude API, the response returned when a safety classifier declines a request, comes back with HTTP status 200. Because that status means success, error handlers never see the refusal and automatic retries don't fire for it. Detection is left to the application, which identifies a refusal by checking whether the response's `stop_reason` is `refusal` before reading the content.